Grouped by family, these Claude models support a refusal retry from inside the SDK. Fable has `claude-fable-5-2`, `claude-fable-5-1`, and `claude-fable-5`. Mythos has `claude-mythos-5-2`, `claude-mythos-5-1`, and `claude-mythos-5`. Opus has `claude-opus-5-6`, `claude-opus-5-5`, and `claude-opus-5`. Sonnet has `claude-sonnet-5-6` and `claude-sonnet-5-5`, and Haiku has `claude-haiku-5-5`. Together the twelve are the supported models of client-side fallback, a beta SDK middleware feature.